**How to start AI alert triage with a single rule**

In "Preparing your security program for AI-accelerated offense," Anthropic recommends placing a model at the front of the alert queue, so that each inbound alert receives an automated first-pass investigation before a person looks at it. The post calls this a "triage agent." It has read-only access to the Security Information and Event Management (SIEM) platform and a well-scoped set of query tools, and it can point analysts to the alerts that most need human judgement. The steps below combine the post's advice on getting there.

1. **Instrument dwell time and coverage first.** Anthropic puts these two metrics ahead of everything else because AI automation has the greatest ability to move them, and both matter most when exploit windows shorten.
2. **Choose one noisy rule** whose false positive rate is known to be high.
3. **Connect a frontier model to that rule's alert stream**, with read-only access to the underlying data.
4. **Keep the tool set minimal:** query, think, report. Let the model pick its own investigation strategy, and judge its output against operational metrics.
5. **Require a structured disposition for every firing.** A human can then accept, reject or escalate it.
6. **Measure agreement with a human reviewer for two weeks.**
7. **Move to the next rule only if the agreement rate is tolerable.** The post says automating the whole queue at once is not worth attempting.

The destination is first-pass triage at 100% coverage. According to Anthropic, a well-scoped agent can investigate every alert, whereas human analysts might examine only those above a given severity threshold.